Medium blue `#BDD7EE` with black bold text is the default look for key outputs (IRR, MOIC, Exit Equity) in a Leveraged Buyout (LBO) model. Headers such as Sources & Uses or Operating Model take white bold text on dark blue `#1F4E79`, and column headers such as Year 1 and Year 2 take black bold text on light blue `#D9E1F2`. Inputs sit on light grey `#F2F2F2` or white; calculated cells stay white and unfilled. Colors specified by the user or template override these defaults, which come from the lbo-model skill in Anthropic's anthropics/financial-services repository.